While wiring up a standup-summary bot for Slack, a Go developer holds an access token in one hand and the agent definition in the other. He has entered the Slack tool service's name and address, and is now hunting for somewhere beside them to paste the token.

In Claude Managed Agents (the `client.Beta` namespace of the Go SDK), the token does not go there. The `MCPServers` declaration on an agent identifies an MCP server, an external service that provides tools, and carries no authentication:

```go
MCPServers: []anthropic.BetaManagedAgentsURLMCPServerParams{{
    Name: "slack",
    URL:  "https://mcp.slack.com/mcp",
}},
```

His token belongs in a vault, the object that stores credentials for MCP server URLs. He creates one with `client.Beta.Vaults.New`, adds the credential with `client.Beta.Vaults.Credentials.New`, and passes `VaultIDs: []string{vault.ID}` when calling `client.Beta.Sessions.New`. The session then brings the credentials for the server that the agent declared.